**The `container_upload` content block**

`container_upload` is the Claude Messages API content block that sends a file stored with the Files API to the code execution tool. It is written with two fields, `type` and `file_id`, where `file_id` is the `id` from the upload response. Its shape differs from `document` and `image` blocks: those nest the ID inside a `source` object, while `container_upload` has no `source` and carries `file_id` at the top level.

```json
{
  "type": "container_upload",
  "file_id": "file_011CNha8iCJcU1wXNR6q4V8w"
}
```